# How to Get IP Allowlisting Enabled for a Claude Enterprise Organization

IP allowlisting limits access to Claude through your organization to a list of approved IP addresses. Your organization prepares the list, and Anthropic adds it to your account.

**Before you start:** check your plan. Only Enterprise plans can use IP allowlisting.

## Step 1: Find every approved access point

Write down each network location from which people need to reach Claude:

- Office locations
- VPN exit points, the addresses that traffic appears to come from when someone is connected to your VPN
- Any other approved access points

Completeness matters in this step. If a required range is left off, users could be locked out of Claude.

## Step 2: Express the locations as CIDR ranges

Claude's IP allowlisting supports CIDR ranges, a notation that names a block of addresses with a base address, a slash and a prefix length. Entries take this form:

```
10.0.0.0/8
2001:db8::/32
```

Those two lines only illustrate the format. Your list should hold the ranges that your own offices, VPN exit points and other access points use.

## Step 3: Review the list for gaps

Compare the compiled ranges with the locations from Step 1. An office that appears in the first list and has no matching range in the second is an office whose staff could lose access.

## Step 4: Send the list to Anthropic

Reach out to your Anthropic Contact or to the Anthropic Support team and share the CIDR ranges. They can add the ranges to your account's allowlist, which enables the feature.